**Q: I sorted my subagent's prompt the way the single-agent-loop-kit says, and nothing was left for a skill. Did I do something wrong?**

A: Nothing went wrong. In the fold step of Anthropic's single-agent-loop-kit, where a subagent is absorbed into the main agent, the skill body receives only procedure and domain knowledge: how to do the job, in what order, and what to watch for. Hard limits move into tools, and persona and tone are deleted. When no line of the prompt remains for the skill body, no skill is written. The kit says a thin subagent often turns into tools alone, and it describes that outcome as "a good result". You build the tools, give them to the main agent and skip the skill.